**Which environment variables tell a Claude Code self-hosted runner on a VM to use my Agent Proxy? Do all the certificate variables get the same file?**

They don't. The example `claude-runner.service` systemd unit for Debian or Ubuntu sets four variables for the self-hosted Agent Proxy (public beta):

```ini
Environment=SELF_HOSTED_RUNNER_AGENT_PROXY_URL=https://<proxy-host>:8443
Environment=NODE_EXTRA_CA_CERTS=/etc/ssl/agent-proxy-cas.pem
Environment=SSL_CERT_FILE=/etc/ssl/certs/ca-certificates.crt
Environment=REQUESTS_CA_BUNDLE=/etc/ssl/certs/ca-certificates.crt
```

`SELF_HOSTED_RUNNER_AGENT_PROXY_URL` gives the runner the proxy's address, over HTTPS on port 8443; replace `<proxy-host>` with your proxy's hostname. `NODE_EXTRA_CA_CERTS` points at `/etc/ssl/agent-proxy-cas.pem`, the file created when you add the proxy's CAs. `SSL_CERT_FILE` and `REQUESTS_CA_BUNDLE` both point at `/etc/ssl/certs/ca-certificates.crt`.